**Q: Our old integration sends the Claude key in `x-api-key`. Do we have to rewrite it, or should we add a Bearer header next to it while we transition?**

You don't have to rewrite it, and you shouldn't double up. For direct HTTP requests, the Claude API accepts a Developer API key in either of two headers. One is `Authorization`, with the key placed after the word `Bearer`. The other is `x-api-key`, which is the legacy option and can still be sent instead.

A request should carry only one of the two. If you switch, remove `x-api-key` in the same change that adds this line:

```http
Authorization: Bearer YOUR_API_KEY
```

The key itself is the same secret in both cases; only the header differs.